**Company profile: Caylent**

**Business.** Caylent is a cloud consultancy in North America that helps more than 1,200 customers build and run systems on Amazon Web Services. It holds AWS Premier Tier Services Partner status.

**Main Claude-based system.** Caylent Accelerate™ is an agentic delivery system in which hundreds of Claude instances work in parallel. Anthropic's case study of Caylent credits it with completing migrations in days instead of months.

**Claude inside the company.** Chief Technology Officer Randall Hunt summarized the relationship as "Caylent runs on Claude." By his account, Claude Enterprise is deployed company-wide, Claude Code is the primary development tooling for engineers, and Claude Tag is instrumented in several workstreams across departments. Caylent's global context management and autonomous backlog development systems were built entirely on Claude models. Hunt said the same patterns are applied for customers through Accelerate and through ACE, the company's Anthropic consulting division.

**Flagship engagement.** Among Accelerate's earliest projects was a migration for the software company Arborgold, from SQL Server to Amazon Aurora PostgreSQL. The estate was more than a decade old and held 2,500 stored procedures in five database clusters. Accelerate's first read identified 1,850 of those procedures as dead code untouched by any workload in years. Claude retired these objects, which a manual team would have translated regardless.

**Other reported results.** Across four further customer engagements, Caylent reported database migrations completed 58% to 82% faster. The 58% figure belongs to a global enterprise SaaS customer, which also eliminated $600,000 in annual licensing. In cloud operations, Caylent reported expediting 70% of remediation work and reducing mean time to resolution by 40%.